Priya administers her company's Claude Tag setup. A colleague's ticket mentions one network rule by its ID, and she wants to read that single rule without looking through everything else in the Bundle.

The Claude API's beta organization endpoints for Claude Tag include Get Bundle Domain for this job. A Bundle Domain is a network rule that belongs to a Bundle, and the endpoint retrieves exactly one of them:

```
GET /v1/organizations/claude_tag/bundles/{bundle_id}/domains/{domain_id}
```

Priya fills in two values: the identifier of the Bundle that holds the rule and the identifier of the rule itself. She sends the GET request to `https://api.anthropic.com`, and a successful call comes back with status 200 and a `BetaClaudeTagBundleDomain` object describing that one rule.